`env -u`, given once for each credential variable, lets a single command of `ant`, the Anthropic CLI, run on its login profile. An exported `ANTHROPIC_API_KEY` or `ANTHROPIC_AUTH_TOKEN` would otherwise override the profile saved by `ant auth login`. The prefix strips both for that command only, so the exports remain in the shell:

```sh
env -u ANTHROPIC_API_KEY -u ANTHROPIC_AUTH_TOKEN ant auth status
```

Setting `ANTHROPIC_API_KEY=""` is no substitute, since an empty key still wins its precedence slot.